Some document collections cannot be handled by prompt stuffing, which means pasting all of the text into a prompt for Claude. A developer on the Claude API can still work with such collections by accepting more upfront effort and giving up some simplicity, gaining scalability and efficiency in exchange. That trade defines Retrieval Augmented Generation (RAG), in which documents are broken into chunks and only the most relevant chunks enter the prompt.